**A user's skill stops working after it is saved**

Suppose a skill contains a Windows batch file, a file with a signature or hash, or text that points to a file whose name includes a curly quote, and it fails after the user saves it. A likely cause in Claude Desktop on third-party (3P) is skill scanning, which rewrites some characters in text files while leaving file names alone. The same can happen to an uploaded plugin. No exemption exists, so an administrator can't exclude that one skill or plugin from the rewriting.